`prefix_diff.py`, a diff script used when migrating a harness to preserved thinking on the Claude API, has a blind spot concerning adjacent thinking blocks. When a turn contains thinking blocks with no other block between them, the API's preserved-thinking check verifies them together, so a client has to send all of them or omit all of them. The script does not test this rule, which means a clean result from it says nothing about whether such a group was split.